A property manager's Python worker triages maintenance requests with Claude. Its single function defines the assistant and then starts the job, so the definition step repeats for every leaking tap.

Claude Managed Agents (beta) code should separate setup from runtime. `agents.create()`, which saves the agent's configuration, belongs in a setup script or a guarded block. The returned ID is persisted in a config file, env var or secrets manager. Every run loads it and calls `sessions.create()` to start a session.

With the Python SDK, where `load_id`, `save_id` and the two argument dictionaries are the app's own:

```python
agent_id = load_id()
if agent_id is None:
    agent = client.beta.agents.create(**agent_config)  # model, system, tools
    agent_id = agent.id
    save_id(agent.id, agent.version)

session = client.beta.sessions.create(agent=agent_id, **other_session_fields)
```

Creation happens on the first request only; later requests go straight to starting a session.